**Human-in-the-loop confirmation**

Human-in-the-loop confirmation means a computer use agent pauses and requests the user's approval before performing an irreversible action. Anthropic's May 2026 article "Best practices for computer and browser use with Claude" gives submitting forms, making purchases, sending messages and modifying data as examples. It calls this practice "the single most effective mitigation against prompt injection regardless of classifier performance." The article recommends it for any deployment, because classifiers are one layer of defense and not a complete solution.